`ServiceToolInput`, the example input model for an MCP (Model Context Protocol) tool in the Python guide of Anthropic's mcp-builder skill, configures Pydantic through `model_config` with three options. `str_strip_whitespace=True` strips whitespace from strings automatically, `validate_assignment=True` runs validation on assignment, and `extra='forbid'` disallows extra fields.

```python
class ServiceToolInput(BaseModel):
    '''Input model for service tool operation.'''
    model_config = ConfigDict(
        str_strip_whitespace=True,  # Auto-strip whitespace from strings
        validate_assignment=True,    # Validate on assignment
        extra='forbid'              # Forbid extra fields
    )
```